Priya had just joined a small platform team and been handed the pager. After her second night of chasing alerts by hand, she wanted to watch someone build an automated helper for outages from start to finish, with real commands on screen and at a time of her choosing.

Anthropic's webinar "Cooking with Claude: Building an SRE Incident Response Agent" matches that request. SRE stands for site reliability engineering, the work of keeping services running. In the session, Gagan Bhat from Anthropic's Applied AI team shows how to build an SRE incident response agent with Claude Managed Agents. The pieces are wired together end to end, live in the terminal, so Priya can follow the whole build. The webinar is available on demand, which means she can watch it between shifts instead of attending at a fixed hour.